**Q: I manage our GitHub Enterprise Cloud allow list by hand and would rather not turn on inheritance for installed apps. Can the Claude GitHub App still get through for Code Review?**

Yes. IP allow list inheritance for installed GitHub Apps is the route that needs no manual configuration, because the Claude GitHub App registers its IP ranges, but it isn't the only route. You can instead add the ranges to your GitHub allow list manually, using the published Anthropic API IP addresses.

The same published addresses are what you use to configure other firewalls. If your organization restricts access by IP address and takes neither route, the Claude GitHub App behind Code Review for Claude Code (Team and Enterprise plans) may be unable to access your repositories.